A sports-statistics site reaches the Claude API through its own in-house HTTP wrapper written in TypeScript, with no Anthropic SDK involved. The site already traces its requests, but nothing ties the API's side of a call to the page load that triggered it.

Without the SDK, the application attaches the trace context itself. In OpenTelemetry, a span records one operation, and the active span is the one currently running. Injecting that span's context into the request headers links the Claude API's spans to the site's trace. The approach fits raw HTTP or any other client:

```typescript
import { context, defaultTextMapSetter } from "@opentelemetry/api";
import { W3CTraceContextPropagator } from "@opentelemetry/core";

new W3CTraceContextPropagator().inject(context.active(), headers, defaultTextMapSetter);
```

In this line, `headers` is the object holding the outgoing request's headers. The wrapper runs the injection while the site's span is active and before the request is sent, so that `context.active()` refers to the page load being served.